**Q: We'd be feeding this thing broker reports and company materials we didn't write. How does the market-researcher template in anthropics/financial-services deal with outside documents?**

The `market-researcher` managed-agent template treats third-party reports and issuer materials as untrusted, and it uses three-tier isolation to handle them:

1. **`sector-reader`** is the one tier that touches untrusted documents. It has only `Read` and `Grep`, and no connectors.
2. **`comps-spreader` and the orchestrator** share the middle tier. They do not touch untrusted documents, and they hold the read-only CapIQ and FactSet connectors.
3. **`note-writer`** is the Write-holder, with `Read`, `Write` and `Edit`. It has no connectors and does not touch untrusted documents.

So the tier that reads outside material is separate both from the tier with data connectors and from the tier that writes files.